**I opened the Claude Science desktop app docs and they say it's closed. Is my research gone?**

Your work is still there. The standalone Claude Science desktop app has closed, and Claude Science now lives inside Claude. Access to the old app ended on December 16, 2026, and Enterprise organizations kept it until January 8, 2027. The end of access doesn't delete anything you saved. To keep using that work, bring it into Claude at claude.ai/move-claude-science. One caution applies: the old app stored your content locally on your computer, so if your IT team wipes the app's data folders before you move your work, the wipe removes what you could have added.